**Given only a Claude Managed Agents session ID, can I tell whether a self-hosted server or the hosted service created it?**

Only in one direction. An ID beginning `sesn_local_01…` points to a self-hosted server that has `server.id_marker` at its default, `local`. That setting (environment variable `CMA_SERVER__ID_MARKER`) controls the text that comes after the prefix in each ID the server creates.

An ID beginning `sesn_01…` is ambiguous. The hosted service uses that form, and so does a self-hosted server whose YAML settings file contains:

```yaml
server:
  id_marker: none
```

If you want the IDs from your own servers to stay recognizable, leave the marker at `local`.